**`analytics.summaries.list` and `analytics.users.list` (Anthropic TypeScript SDK)**

`client.organization.analytics.summaries.list` calls GET /v1/organizations/analytics/summaries, and its return type is `AnalyticsSingleDayActivitySummariesPageCursor`. `client.organization.analytics.users.list` calls GET /v1/organizations/analytics/users, and its return type is `AnalyticsUserActivitiesPageCursor`. Both methods accept a single parameters object, written as `{ ...params }`, and neither takes an ID as a positional argument.

```ts
client.organization.analytics.summaries.list({ ...params }) // -> AnalyticsSingleDayActivitySummariesPageCursor
client.organization.analytics.users.list({ ...params })     // -> AnalyticsUserActivitiesPageCursor
```